If a tolerance stated by the manufacturer and an inference both bear on a machine failure, the stated tolerance wins, and it wins every time. The position comes from Anthropic's Claude for Manufacturing plugin, where the breakdown-diagnosis skill's evidence-sources reference holds it as part of its treatment of the manufacturer's manual. That manual, a PDF kept in a document library, is where such tolerances are found.